`developer_settings.json` is the file that enables Chrome's developer tools inside Claude Desktop, a Model Context Protocol (MCP) client. Create it with `allowDevTools` set to true, and the tools become available for investigating client-side errors.

On macOS:

```bash
echo '{"allowDevTools": true}' > ~/Library/Application\ Support/Claude/developer_settings.json
```

On Windows, in PowerShell:

```powershell
'{"allowDevTools": true}' | Set-Content "$env:AppData\Claude\developer_settings.json"
```

Both commands write the same JSON, and the destination folder differs by platform.